**Five mistaken beliefs about Claude API citations, corrected**

These corrections apply to Messages API requests in which a `document` block sets `"citations": {"enabled": true}`.

**"The cited passage is the sentence shown to the user."** A cited response block keeps two strings. Its `text` is how Claude phrased the claim, such as "the grass is green". Each citation's `cited_text` is the exact passage from the document, and that value is not counted toward output tokens.

**"`cited_text` is always trimmed."** For the plain text document "The grass is green. The sky is blue.", the first sentence comes back as "The grass is green. " with its trailing space, covering characters 0 to 20. The second sentence runs from 20 to 36.

**"All locations count from the same number."** Character indices and block indices start at 0, but page numbers start at 1. What the three location types share is an exclusive end value. A passage on page 5 of a PDF is reported with `start_page_number` 5 and `end_page_number` 6.

**"Seeing `content` twice in a source is a typo."** A custom content document, whose blocks the developer supplies as ready-made chunks, needs both occurrences:

```json
"source": {
  "type": "content",
  "content": [
    {"type": "text", "text": "First chunk"},
    {"type": "text", "text": "Second chunk"}
  ]
}
```

The first names the source type and the second is the field holding the list of blocks.

**"A streamed citation delta contains the block's whole citation list."** Each `citations_delta` carries a single object under `delta.citation`. The client adds that object to the `citations` list of the current `text` content block, and it must append rather than replace.